The code `plugin_name_taken` in `error.details.error_code` accompanies a `409` from the Claude Enterprise Plugins API. It reports that the marketplace already holds a plugin with that name, and `error.details.plugin_id` points to the holder:

```json
{
  "type": "error",
  "error": {
    "type": "invalid_request_error",
    "message": "...",
    "details": {
      "error_code": "plugin_name_taken",
      "plugin_id": "plugin_01Hq3vX8kZcN2mB7pR4tY9wL"
    }
  },
  "request_id": "req_018EeWyXxfu5pfWkrYcMdjWG"
}
```

Someone else might have made that plugin. Get it and read `created_by`, which is `null` when no creator is recorded. Add versions to it only if it is the plugin you meant to update. In any other case, including a response with no `plugin_id`, pick a different name.